**My router picks between `claude-haiku-5-5`, `claude-sonnet-5-6` and `claude-opus-5-6` per request. Should I keep an allowlist of which ones can have their history trimmed by the API?**

You don't need one for availability. The feature you're describing is context editing, and it is offered through the Messages API with support for all models on each supported platform. All three of your models qualify.

The supported platforms are the Claude API, Amazon Bedrock, Amazon Bedrock (bedrock-runtime), Claude Platform on AWS, Claude Models on Google Cloud (Anthropic managed and Google managed), and Microsoft Foundry. The status is beta everywhere, so whichever model the router selects, the request includes `context_management` and the beta header `context-management-2025-06-27`.